**A heavy user who joined by URL and landed on a lower seat**

Jonas leads a data team and planned for his newest developer to have one of the company's higher-tier Claude seats. To save time, he forwarded her the join URL that an admin had posted on the team wiki. She got in without trouble, but on the lowest tier that was available.

That result follows the rule for invite links on Claude Team and Enterprise plans. New members who join via an invite link are assigned to the lowest available seat tier. If none are available, the assignment defaults to a standard seat.

When the seat type matters from the start, an email invitation suits the case better. An Admin or above goes to Organization settings > Members, clicks "Add member," and selects the seat type as one of the steps.